**What order should my 401 recovery logic follow?**

*I'm writing the retry path for Claude API calls that use a linked customer's access token. What comes first after an `authentication_error`?*

Begin with the steps that don't involve the customer. In linked billing (beta), a 401 `authentication_error` on a customer's token is handled this way:

1. Send the request again with the newest access token that you hold for that customer, or refresh the OAuth tokens.
2. Link the customer again only when one of these is true:
   - their profile shows as **Unlinked**
   - you hold no refresh token for them
   - the refresh returns `invalid_grant`

When none of the three applies, leave the link alone, because a 401 can come from nothing more than an expired or replaced token.